**We run fail-closed with Requests inspected at 50. Are the other half of requests blocked, since they got no verdict?**

No, they go through. **Requests inspected (%)**, under **Rollout** in the Inference hooks settings for Claude Enterprise, samples traffic while you bring your AI security server up. Requests and files outside the sample proceed without inspection, even when failure handling is **Block the request**.

The value runs from 0, which turns inspection off, to 100, which inspects everything. Each request rolls once, and that roll covers its whole conversation turn. A single conversation can therefore have some turns inspected and others skipped. Set the value to 100 when you want no traffic left out by sampling.